**May 30 and June 20, 2024 in Claude's release history**

Two dates about three weeks apart marked distinct Claude releases in 2024, according to the reference answers in the Claude Cookbook's retrieval augmented generation guide of July 2, 2024. They did not belong to a single launch. The earlier date, May 30, was when tool use, in which Claude requests that an application run a tool, became available. The later date, June 20, was the general availability of the model Claude 3.5 Sonnet.